**Using X.509 certificates to authenticate Claude Code to Google Cloud**

Teams that authenticate with X.509 certificate-based Workload Identity Federation can use that method for Claude Code on Google Cloud's Agent Platform, the service formerly named Vertex AI. Authentication there is the standard Google Cloud kind, and the certificate-based method works through the same Application Default Credentials chain. To tell Claude Code where the credential configuration file lives, put its path in the `GOOGLE_APPLICATION_CREDENTIALS` environment variable.